A venture associate wants to know who runs a privately held startup, and she doubts that public filings can tell her. In the Archil EDGAR demo from anthropics/claude-quickstarts, where analyst agents work on SEC data, insider filings only cover SEC registrants. A private company can still appear in the Form D data, and the demo's agent says what the data cannot show.

The demo's `seed.py` script loads two quarterly series besides the insider tables. The SEC's Form D data sets cover private offerings since 2008, with the officers and directors of the private companies raising money, so that is where her startup may turn up. The SEC's Financial Statement Data Sets hold every number in every 10-K and 10-Q since 2009, at about 640 MB a quarter.